When an application moves to a newer model, for instance from Claude Opus 4.8 to Claude Opus 5, and pays for more tool rounds and longer writing at flat accuracy, the prompt is a likely cause. The newer model follows literally what was written to compensate for its predecessor. Look for this stale, over-specific instruction: a self-built reasoning scratchpad, a required step-by-step procedure, or phrases like "be maximally thorough" and "verify twice."